**Q: I figured that once my MCP App goes full screen, Claude's message box disappears and I own the whole window. Is that right?**

Not necessarily. In full screen mode, the conversation composer, the box where users type to Claude, can remain visible. That lets people continue talking to your MCP App through Claude while they look at it.

Design the UX to work with the composer present rather than assuming it's gone. Don't build your own chat input to replace it, since conversational UI that duplicates Claude's features is a pattern to avoid. On mobile, the chat input and navigation bar are overlaid on the full screen app, so keep critical UI inside the safe area.